`subagents: {"type": "enabled", "predefined_agents": [...]}` declares the roster for a Claude Managed Agents (beta) agent on the `multiagent_20261001` type. The roster is optional, holds at most 20 entries, and lists the agents available for direct delegation. It is not the only pool of delegates: while `subagents.inline_agents` keeps its default of `{"type": "enabled"}`, the agent can also delegate to agents that it defines itself. Amazon Bedrock supports only the `coordinator` type, which delegates solely to the agents it lists.